**Q: Our firm has no AI policy yet. Can Claude help us get a first draft, and what about once we have one?**

Anthropic's AI Governance Legal plugin for Claude addresses both stages. It ships with a policy-starter skill that drafts a firm AI policy from published model policies. A skill is a reusable, encoded workflow that teaches Claude to complete a specific task in a repeatable way. For ongoing work, AI Governance Legal triages AI use cases against your governance tiers, runs impact assessments, and reviews vendor AI terms. It also checks whether your AI policy has kept pace with your practice.